When a customer of a meal-kit delivery service complains about an odd result, the support lead pastes a session ID into chat and asks the developer what the Claude agent did. Every Claude Managed Agents session has a trace at a predictable address: `https://platform.claude.com/workspaces/default/agents/sessions/{session_id}`. A PHP SDK application can print the full link right after creating the session with `$client->beta->sessions->create()`:

```php
echo "Trace: https://platform.claude.com/workspaces/default/agents/sessions/{$session->id}\n";
```

One part of the path depends on the API key. The segment `default` is correct only when the key belongs to the Default workspace. If the meal-kit team's key lives in another workspace, the developer replaces `default` with that workspace's ID and leaves the rest of the URL unchanged. Saving the finished link next to each order gives the support lead something to click.